The `hooks/` directory of enterprise-devops, the sample Claude Code plugin in the plugin-structure skill's advanced example (plugin-dev plugin, anthropics/claude-plugins-official), holds the configuration file `hooks/hooks.json` and a `scripts/` folder. Shell scripts inside `hooks/scripts/` are split into three subfolders according to their purpose.

```
hooks/
├── hooks.json
└── scripts/
    ├── security/
    │   ├── scan-secrets.sh
    │   ├── validate-permissions.sh
    │   └── audit-changes.sh
    ├── quality/
    │   ├── check-config.sh
    │   └── verify-tests.sh
    └── workflow/
        ├── notify-team.sh
        └── update-status.sh
```